Evaluating skill output quality is the stage that follows description optimization for an Agent Skill. Once the `description` in `SKILL.md` triggers reliably, meaning agents load the skill on relevant prompts and skip it on others, the author turns to whether the skill produces good outputs. The work consists of setting up test cases, grading the results and iterating.